A company research draft that only describes the business, or that leaves sources uncited, falls short. So does one that lacks specific examples and quantitative data, omits any of the 9 required sections, misses their target word counts, or lands outside 6,000-8,000 words, a total that is meant to be verified by checking the count. Each shortfall corresponds to one of the success criteria for Task 1, Company Research, in the initiating-coverage skill that Anthropic includes in the equity-research plugin of its `anthropics/financial-services` repository on GitHub.